Eight steps take a client performance report from setup to finished files: report parameters, performance summary, allocation overview, holdings detail, market commentary, activity summary, planning notes and output, in that order. This sequence is the workflow written into client-report, a skill of the meeting-prep-agent plugin in Anthropic's GitHub repository anthropics/financial-services.